**Where does the aggregator plug in, and when do I read from it?**

*I created a `MessageContentAggregator` in my C# app, but I can't see how it gets connected to the Claude stream. Do I feed it each event inside my loop?*

You attach it to the stream itself. In the Claude API C# SDK, chain `.CollectAsync(aggregator)` onto `CreateStreaming`, and the aggregator collects events during the same `await foreach` pass in which you handle them:

```csharp
var aggregator = new MessageContentAggregator();
await foreach (RawMessageStreamEvent streamEvent in client.Messages.CreateStreaming(parameters).CollectAsync(aggregator))
{
    // handle streamEvent
}
Message message = aggregator.Message();
```

Call `aggregator.Message()` once the loop has finished to get the final `Message`. Sharing a single pass matters because each pass over a stream sends a new request. With `client.Beta.Messages`, use `BetaMessageContentAggregator`.